**Get Slack Channel: stored values by default**

Get Slack Channel, in the Claude Tag API (beta, Claude Enterprise organizations only), reads a channel by its `slch_` ID, which comes from a lookup by Slack's IDs. Leave out `include_inherited` and the response holds stored values only, with `null` in the JSON for any setting that the channel inherits. Java and PHP spell the parameter `includeInherited`, and C# and Go spell it `IncludeInherited`. Stored values don't settle whether Claude is on in the channel. For that, read what applies there.